An impact investor looking at humanitarian organizations wants to know whether any of them connect AI to their investing and market work, beyond using it for program reports. Prosper Global, a humanitarian organization with more than 200 programs across 35+ countries, has such an effort: its Innovation Catalyst platform. Nayid Orozco, the organization's AI Solutions and Delivery Manager, described the platform in a Q&A with Anthropic about Prosper Global's use of Claude. Orozco said Innovation Catalyst weaves AI for social impact through three of Prosper Global's capabilities: impact investing, innovation, and market-facing work. Orozco called it an effort taking shape, and named it alongside the Impact Alliance, a collaboration with Save the Children and CARE, when asked where Prosper Global's AI work goes next.